**My connector's auth handler redirects to Claude whenever it sees `idp_hint=claude`. Simple and stateless. Any problem with that?**

There is one: the person can end up trapped in a redirect loop. In the signing in with Claude beta, `idp_hint=claude` is the parameter Claude adds to its authorization request when someone chooses **Continue with Claude**, asking you to skip your login form. Your authorization server should honor it a single time for each Claude request that it has saved.

That makes the handling stateful. You save Claude's request in the browser session under a new random value, and you need to track whether the hint has been used for that saved request. Once you have sent the person to Claude's approval page because of the hint, don't let the same parameter trigger the redirect again for that request.